Auto mode in the Code part of Claude Desktop changed in v6.28899.2 (2026-11-19) to ignore allow rules that run any package. Its safety check decides those commands instead. The change covers `pnpm dlx`, `npm exec`, `yarn dlx`, `bun x` and `pnpx`. Auto mode ignores this rule:

```
Bash(pnpm dlx *)
```

A rule that names the package keeps working:

```
Bash(pnpm dlx cowsay:*)
```